A marketing team works in fortnightly cycles, and its manager is tired of setting up, starting and ending each one by hand in Jira Cloud. She wants a small automation for the whole cycle.

Jira's name for the cycle is a sprint. The Jira API reference in the jira-api skill of Anthropic's claude-tag-plugins repository says a sprint is created with `POST /rest/agile/1.0/sprint`, whose body has `originBoardId`, `name`, `startDate`, `endDate` and `goal`.

Later changes go through `PUT /rest/agile/1.0/sprint/{id}`. That body can set `state` to `active` or `closed`, along with `name`, `startDate`, `endDate` and `goal`. Her automation therefore creates the sprint with the `POST`, starts it with a `PUT` setting `state` to `active`, and ends it with another setting `closed`.